# How to Keep a Decider Within srt-proxy's Protocol Limits

A decider is the process that allows or denies each request passing through `srt-proxy`, the standalone HTTP proxy of Anthropic's Sandbox Runtime. These steps apply to decider protocol version 1, where all sizes are counted in UTF-8 bytes.

**1. Size the reader for what can arrive.** The proxy never sends a request the decider could not read. It answers 400 with `X-Deny-Reason: bad_request`, without asking, when a request passes any of these limits:

| Item | Limit |
| --- | --- |
| Header values (Host apart; a name with no value counts as one) | 190 |
| Header names and values | 64 KiB |
| `host`, `hostHeader`, `sni`, `path`, each | 8 KiB |
| The whole `req` frame | 1 MiB |

**2. Check each verdict before writing it.** The same limits govern an allow's `setHeaders`. Its `removeHeaders` may hold at most 190 names and 64 KiB, and a reason may be at most 1 KiB. An oversized verdict breaks the protocol.

```json
{"t":"verdict","id":7,"action":"deny","status":451,"reason":"not here"}
```

**3. Treat a violation as fatal.** A malformed frame, a verdict for an id nothing waits on, or a second `need_body` (a request for the body) kills the link, whichever side caused it. All pending and later requests get 503 and the proxy shuts down.

**4. Keep the stream open.** If the decider's stream ends, pending requests get 503 and the proxy exits, since it never forwards anything without a decider.

**5. Leave two cleanups to the proxy.** Hop-by-hop headers in any spelling and request trailers never reach the upstream. When the decider places a credential through `cred` and `credential`, the client's own credential headers are removed first.